The reg-gap-analysis skill in the ai-governance-legal plugin of Anthropic's claude-for-legal repository carries a cite-check warning: its citations were generated by an AI model and have not been verified against primary sources. Before relying on any citation, whether a statute, regulation, delegated act, guidance or case, a user should run a verification pass in a legal research tool such as Westlaw, CourtListener or the firm's platform. The pass checks accuracy, currency and subsequent history.